An online retailer already uses Claude models through Google Cloud's Agent Platform for its product search. Marcus, the infrastructure lead, now wants the requests from developers who sign in through the company's Claude apps gateway to go to that same platform.

He adds an upstream, the gateway's term for a place that inference is sent, to `gateway.yaml`. The provider name for Google Cloud's Agent Platform is `vertex`:

```yaml
upstreams:
  - provider: vertex
    region: us-east5
    project_id: example-prod
    auth: {}
```

`region` and `project_id` identify where the requests go. The empty `auth` block is intentional: it tells the gateway to authenticate with Application Default Credentials, which is the preferred option. A service account key file also works, written as `auth: { service_account_json: /secrets/sa.json }`, but Marcus keeps `auth: {}` because his environment already supplies credentials.